**When the Enterprise Admin Console fits**

The Enterprise Admin Console lets an organization manage the configuration of Claude Desktop on third-party (3P), the standard app running in third-party inference mode, from one central place without operating MDM profiles or a server. It carries a condition: users must be able to sign in to Claude Desktop with a Claude account tied to their work email. To get started, contact your Anthropic representative to have an organization provisioned.